Months ago, someone at Amara's company registered an encryption key with the company's Anthropic organization outside Terraform. Amara now manages that organization as code and wants Terraform to take over the existing record instead of creating a new one.

The Anthropic Terraform provider supports import for the `anthropic_external_key` resource, which represents a CMEK external key config belonging to the organization. The `terraform import` command takes the resource address followed by the key's ID:

```shell
terraform import anthropic_external_key.example_external_key '<external_key_id>'
```

Here `example_external_key` is the resource name in the configuration, and Amara substitutes her own. In place of `<external_key_id>` she gives the identifier of the existing config. That identifier is a tagged ID prefixed `ekey_`, or, on Claude Platform on AWS, an AWS KMS key's ARN.